**Claude Desktop 19.39161.1 or later: device updates with preinstalled programs**

Claude Desktop 19.39161.1 or later lets an administrator leave device updates on while SSH hosts use preinstalled programs. The condition is that each release's remote server and Claude Code are installed on every host soon after the release. Put them beside the old versions, because devices that haven't updated yet still need those. Don't skip a release: a few releases together can leave a host's copy of Claude Code too far behind the device's own.